**Smallest possible tool for Claude's Python tool runner?**

An adder fits in a few lines:

```python
from anthropic import beta_tool

@beta_tool
def calculate_sum(a: int, b: int) -> str:
    """Add two numbers together.

    Args:
        a: First number
        b: Second number
    """
    return str(a + b)
```

The tool runner is the beta feature in Anthropic's Python SDK that executes such functions when Claude calls them. You write no JSON schema here, because `@beta_tool` derives it by inspecting the function's arguments and its docstring, which holds a one-line summary and an `Args:` section. Look at the last line as well: the sum goes through `str()`, since a number has to be encoded as a string before a tool returns it. That string becomes a single text content block.